**Releases that keep deleted sessions' volumes**

Certain earlier releases of self-hosted Claude Managed Agents on Kubernetes leave a session's `/workspace` volume in place after the session is deleted. Those volumes last only until you upgrade away from such a release, because the upgrade deletes them permanently. Copy out every file that you still need before you start the upgrade.